A product manager at a museum audio-guide company tested her ideas by chatting with Claude Opus 5.6 on claude.ai. Now a developer is building the real guide on the Claude API with `claude-opus-5-6`, and he wonders what standing instructions the model had during those chats. He has been trying to coax the model into reciting them.

There is no need to extract anything. Those standing instructions are a system prompt, and Anthropic publishes the one that Claude Opus 5.6 uses on claude.ai and the Claude apps. It appears among the system prompts in the Claude Platform release notes, at https://platform.claude.com/docs/en/release-notes/system-prompts/claude-opus-5-6. The published text is the prompt for claude.ai and the Claude apps and is specific to Claude Opus 5.6, so he can read what was in place during the manager's experiments.